**A thread that resumes before all calls are answered**

Your client has answered only some open tool calls, or none at all, and the thread is already `running` again. That is normal in a Claude Managed Agents (beta) session with async tools, the setting that keeps the agent working during tool calls. Likewise, a user's question can be sent right away without waiting for the calls to finish. Older clients that queue messages or assume a full halt should revise how they handle the `requires_action` idle state.